On a Claude Team or Enterprise plan, the right way to distribute a skill you built depends on who needs it and who should control it. If a few colleagues or, on Enterprise, a group should have it while you stay in charge, share it; skill sharing functions in chat as well as Cowork. If the whole organization should be able to install it from the organization's library, and you accept that the organization takes it over, publish it instead of sharing it.